**Days remaining dropped, but the team's usage didn't rise**

The administrator for a parks department checks his organization's **Analytics** page in Claude for Government and sees fewer days of credit remaining than he expected. His dozen staff members haven't been using Claude more heavily. The department shares a billing account with the city's public works and housing organizations.

Release 2026.12.16.1 explains the figure. It changed the credit burndown and the days remaining on an organization's **Analytics** page to count the spend of all active organizations on that organization's billing account. The parks administrator's numbers therefore include what public works and housing spend, as long as those organizations are active on the same account.

He should read both figures as describing the billing account rather than his department alone, and compare notes with the other organizations' administrators when the burndown speeds up.